A lawyer who handles seafarers' disputes looks at a list of practice types during setup and finds that none describes her work. She does not want to pick the nearest wrong box.

The cold-start-interview skill of Anthropic's employment-legal plugin (claude-for-legal repository) plans for this. Maritime work is among its examples of practices outside the standard categories, along with international arbitration, public international law, amicus-only, academic consulting, pro bono panel, tribal court and military justice.

The skill tells Claude to invite her to describe the practice in her own words: what she does, who for, which jurisdictions and forums, and what the work looks like. Claude builds the profile from that description and flags which template fields were filled, adapted, or left empty because they don't apply. The stated reason is that "A profile built from a forced fit is worse than a sparse profile built from what's actually true."